A timed baseline run executes a Claude API application's current setup to measure how long it takes, and it is the one billed method among the three used to locate where time goes. Because it spends real API money, it comes last and waits for the user's approval. Two unbilled methods precede it: first reading the application's own timing logs, then reading its code. The full order, cheapest first, is logs, code, baseline run.